Interleaved thinking is reasoning that appears between Claude's tool calls, and it covers both client tools and server tools on the Claude API. An agent built with thinking and tools can reason this way and also keep its reasoning from one turn to the next. Adaptive thinking follows a tool result when the result calls for it, on every model that has adaptive thinking. Extended thinking, which is deprecated, does so only with a beta. Within a turn, the agent returns each assistant message whole, with all `thinking` and `redacted_thinking` blocks in their original order.